**Naming pattern for the non-content-block stream pickers in C#**

*Quick one for my team's cheat sheet. Leaving content blocks aside, which TryPick methods exist on a Claude streaming event, and are they spelled with `Raw` in front like the event type?*

Three of them belong on that part of the sheet: `TryPickStart`, `TryPickDelta` and `TryPickStop`. All three live on `RawMessageStreamEvent`, the event type you get when iterating over a stream from `client.Messages.CreateStreaming(parameters)` in the Claude API C# SDK.

Although the type name begins with `RawMessage`, the method names carry neither `Raw` nor `Message`. A line worth adding to the sheet is that `TryPickMessageStop` does not exist and `TryPickStop` is the one to call. The methods for content block events are a separate trio with `ContentBlock` in their names.